The manager of a small guesthouse often gets two kinds of questions at the front desk. Some guests ask where they can go for a ride or a run, and others ask what is worth seeing nearby. Before she adds anything to Claude to help with these questions, she wants to know exactly what it offers.

The komoot connector for Claude provides two tools, and they match her two kinds of questions:

```
find_routes_by_location
find_highlights_by_location
```

The first, `find_routes_by_location`, concerns routes: the connector lets Claude find hiking, cycling, running and mountain biking routes from komoot's community-verified route library. The second, `find_highlights_by_location`, concerns highlights, which are places such as viewpoints, summits, waterfalls, cafés and mountain huts. Both tool names end in "by_location", and komoot helps people discover routes and points of interest near any location, so she can ask Claude about the area around her guesthouse.